**F1 score and recall as checks on review prompt revisions**

F1 score combines precision (how many reported findings are real) and recall (how many real bugs are reported) into one number. Along with recall itself, it is the gain to validate when revising code-review prompts for Claude Sonnet 5. The method is iterative: change the prompt, run it against a subset of your evals or test cases, and see whether recall or F1 score improved.